Whenever a screen capture fails, a greenhouse monitoring agent quietly resends the previous picture of the climate control program. The developer meant it as a stopgap, but it gives Claude Opus 5.5 stale temperatures and no sign of a problem.

The computer use tool (`computer_toolset_20260801`) has a defined way to report a failed action. Send a user message containing a `tool_result` with `is_error: true`, a short description of what went wrong, and `"toolset_name": "computer"`:

```json
{
  "role": "user",
  "content": [
    {
      "type": "tool_result",
      "tool_use_id": "toolu_01A09q90qw90lq917835lq9",
      "toolset_name": "computer",
      "content": "Error: Failed to capture screenshot. Display may be locked or unavailable.",
      "is_error": true
    }
  ]
}
```

The `tool_use_id` is the `id` of the call that failed. If that call was part of a batch action (several calls in one turn), the remaining calls aren't run and are answered "Not executed: an earlier computer action in this turn failed."